Three engineers have messaged Dmitri, who runs developer tooling at a logistics company, with the same complaint: Claude Code's automatic security checks on its own edits seem partly switched off. He wants a short checklist to send back.

All three use the security-guidance plugin, whose layers are a per-edit pattern check and two model-backed reviews, one at the end of a turn and one on commit. A layer commonly skips for one of three reasons:

1. The directory is not a git repository. The end-of-turn and commit reviews need git state and skip outside one.
2. The session has neither Anthropic authentication nor a third-party provider configured. The model-backed reviews skip, and only the per-edit pattern check runs.
3. A `security-patterns.yaml` file exists but PyYAML cannot be imported. The file is ignored, and `security-patterns.json` should be used instead.

Dmitri adds that `~/.claude/security/log.txt` is the first thing to read.